**Was there a talk called "The expanding toolkit" at one of Anthropic's events? A colleague mentioned it, and I'd like to see it if it was recorded.**

Yes, and it was recorded. "The expanding toolkit" was a session at Code w/ Claude 2026, Anthropic's Code with Claude event. The recording is available on claude.com, from the session's page at https://claude.com/code-with-claude/session/sf-the-expanding-toolkit, which offers a "Watch recording" option. The session was billed as a walk through capabilities that had moved into the model over the previous year, such as reliable tool use, context management and computer use.